End of Study Definition, subsection 4.4 in the clinical-trial-protocol skill of Anthropic's anthropics/healthcare repository, fixes when participation and the trial finish. A participant completes the study at the last visit or procedure in the SoA (Schedule of Activities), including final follow-up. The study as a whole ends when the last participant completes the last visit, at database lock, or on a specific date. Early termination criteria include safety concerns, futility, external data, a regulatory decision or a sponsor decision.